**What happens when a Claude Enterprise member has several custom roles**

Placing a member in two groups, one assigned a base role and the other assigned a role that grants one extra capability, causes no conflict in Claude Enterprise. The extra capability is layered on top of what the base role provides, as long as the feature is also on for the organization. This is what makes the base plus additive roles pattern flexible, and it works because custom role permissions are additive.